Planning next year's work, a compliance lead needs two answers about a regulation before anyone compares it line by line with company practice: is the company covered, and how much time is there?

Those are the first questions in the scoping step of the reg-gap-analysis skill, part of the privacy-legal plugin in Anthropic's claude-for-legal repository. To decide whether the regulation applies, the skill has Claude look at jurisdiction (does the company have data subjects, the people whose data it holds, there?), thresholds such as revenue, user count or data volume, and any sector carve-outs.

To answer when, Claude identifies the effective date, the enforcement date and any phase-in. The skill notes that the enforcement date is often later than the effective date, so the two are tracked separately. All of this happens before the diff begins.